**Hi! I hooked our GitHub Enterprise Server up to Claude Code and the test said `Connection test passed, but a second test could not run.` Should I go open a ticket with our network team?**

The step for that message is simpler: try again in a few minutes. The second test is the one that connects to your GitHub Enterprise Server (GHES) instance the way Anthropic-hosted cloud sessions do, and here it couldn't run. To retry, select **Test connection** from the connection's **More options** menu in **Organization settings > Git providers**. Firewall changes belong to a similar-looking message, `Connection test passed, but a second test failed.`, where an instance behind a firewall needs to allow all of Anthropic's outbound IP addresses. GHES support in Claude Code covers Team and Enterprise plans.